The course at https://anthropic.skilljar.com/claude-code-in-action is a free, one-hour course for people learning Claude Code, Anthropic's AI coding agent. The Claude Code communications kit points new users to it in the Slack/Teams version of the launch announcement. There it is labeled "Free 1-hr course" and sits beside the links to the Quickstart and to VS Code.